**Only five diffs after a big refactor command. Where are the rest?**

*A Bash command in Claude Code rewrote a dozen files, but my PostToolUse hook shows just five in `files`.*

That's the cap. In `tool_response.bashEditDiff` (public beta, best effort, Claude Code v2.1.269 or later), three fields work together:

- `files` has diffs for up to 5 changed files, meant for display. Entries look like `{"filePath": "/path/to/src/app.ts", "hunks": [...]}`, and `created` or `deleted` is `true` when the command added or removed that file.
- `moreFiles` is the number of changed files that have no diff in `files`.
- `changedFiles` gives absolute paths of the changed files, at most 200. It is present whenever `files` holds a diff or `moreFiles` is above zero.

Read `changedFiles` for the fuller list of paths.